Showing a new advisor an example that requires no client data is one reason Claude for Financial Advisors opens a folder under `providers/`. A file like `providers/cais/new-advisor-example.md` serves this purpose, and the onboarding skill reads the folder of every system the advisor has just connected. Another reason is finding the piece named in a meeting's action item: a single search is run for it, preceded by a read of the research provider's folder, and that step belongs to the post-meeting skill.